**How is a MessageAccumulator created?**

*Quick one:* In the Anthropic PHP SDK, what do I write to get an accumulator for my Claude stream? Does it matter that some of my calls go through the beta client?

*Answer:* It matters. `MessageAccumulator` gathers stream events into a finished message, and you obtain one from a static method chosen by the endpoint you're streaming from.

```php
use Anthropic\Lib\Streaming\MessageAccumulator;

// stream from $client->messages
$accumulator = MessageAccumulator::forMessages();

// stream from $client->beta->messages
$accumulator = MessageAccumulator::forBetaMessages();
```

Pick the line that matches each call site. In your beta calls, any type checks on events and deltas also need the `Beta`-prefixed classes from `Anthropic\Beta\Messages`.